# Defining the advisor tool in a Messages API request

The advisor tool on Claude Platform lets a faster, lower-cost executor model consult a higher-intelligence advisor model in the middle of generation. It is in beta and needs the header `advisor-tool-2026-03-01`. In the Messages API it is an entry in the `tools` array, and three of its fields are required. `type` has to be `"advisor_20260301"`, `name` has to be `"advisor"`, and `model` holds the advisor's model ID.

```python
import anthropic

client = anthropic.Anthropic()

response = client.beta.messages.create(
    model="claude-sonnet-5",
    max_tokens=16000,
    betas=["advisor-tool-2026-03-01"],
    tools=[
        {
            "type": "advisor_20260301",
            "name": "advisor",
            "model": "claude-opus-5-6",
            "max_tokens": 2048,
            "caching": {"type": "ephemeral", "ttl": "5m"},
        }
    ],
    messages=[{"role": "user", "content": "Build a concurrent worker pool in Go."}],
)
```

This Python request names two models. The top-level `model`, Claude Sonnet 5, is the executor, and the `model` inside the tool, `claude-opus-5-6`, is the advisor. The two must form a valid pair, and each advisor call is charged at the advisor model's rates.

The other two tool fields shown are optional. `max_tokens` is an integer that limits everything the advisor outputs in one call, thinking and text together. It can't be lower than 1024, and when it is left out the advisor model's own output cap applies. `caching` turns on prompt caching for the advisor's transcript across the calls of one conversation. It takes `{"type": "ephemeral", "ttl": "5m" | "1h"}` and defaults to `null`, which is off.

Properties that any tool definition can carry work here as well: `cache_control`, `allowed_callers`, `defer_loading` and `strict`.